**Q: A pathologist colleague asked whether predictions from the Strand AI connector for Claude could help confirm a diagnosis. My understanding is that they can't be used that way. Is that right?**

Your understanding is correct. The Strand AI connector for Claude, which predicts spatial proteomics from H&E histology slides, carries an explicit restriction: "Research use only. Not for clinical or diagnostic procedures." Confirming a diagnosis falls outside that permitted use. The connector also sets a condition on its inputs: slides must be de-identified, meaning identifying information has been removed before upload. Both rules apply together, so a de-identified slide is acceptable input for research work but still does not make the output suitable for clinical or diagnostic use.